`network` is an object in a Claude Code plugin's `plugin.json` manifest that lists the hosts the plugin reaches, written in the syntax of the `sandbox.network.allowedDomains` setting. `claude plugin validate` lists those hosts. The field is informational: it doesn't allow or block any host. It requires Claude Code v2.1.328 or later.

```json
{
  "name": "deploy-tools",
  "network": { "hosts": ["api.example.com"] }
}
```